Sofia, a QA lead, wants to know which shell commands Claude Code launches during test runs, which ones go to the background, and how long Claude allows them. A `PreToolUse` hook matching the `Bash` tool sees all of this before the command executes.

For the Bash tool, which executes shell commands, `tool_input` contains `command` (a string holding the shell command), an optional `description` string, an optional `timeout` number in milliseconds, and the boolean `run_in_background`. With example values, `tool_input` looks like this:

```json
{
  "command": "npm test",
  "description": "Run test suite",
  "timeout": 120000,
  "run_in_background": false
}
```

Her script should tolerate a missing `description` or `timeout`. An oversized `timeout` isn't an error: Claude Code reduces a value above the maximum to the maximum rather than rejecting it. To cover Windows machines using the PowerShell tool, she matches `Bash|PowerShell`.